**`served_version_id` set to the version already live**

`served_version_id`, when it names the version that members already have, makes `POST /v1/organizations/plugins/{plugin_id}` behave in one of two ways in the Claude Enterprise Plugins API. On an unpinned plugin, it pins the plugin irreversibly (`served_version_pinned: true`), so later uploads are no longer served automatically. On a plugin that is pinned and has no version waiting, no field changes, no event is recorded and the version's scan goes unchecked. Even then the pin becomes set through the API, and no field shows it.